`HTTPS_PROXY` is the only proxy variable that a Claude Enterprise MCP tunnel stack needs behind an HTTP forward proxy. Set it on both the setup component and the tunnel client, and start the address with `http://`. In Docker Compose form, the line looks like this:

```yaml
HTTPS_PROXY: http://proxy.example.corp:3128
```

Don't set `HTTP_PROXY`. `NO_PROXY` is unnecessary, because only the connections to Anthropic use the forward proxy.